Nadia, an executive assistant, uses Claude in her browser for two kinds of work: gathering meeting background, and sending messages under her own name. She wants speed and can't decide how much oversight to give up.

For the research, Claude in Chrome's "Automatically approve" mode (paid plans) suits her. It lets Claude work without interruptions and has a protection that "Skip all approvals" lacks: every action is reviewed before it happens. Anthropic tested this safety check extensively before release, including with outside security experts who tried to sneak dangerous actions past it.

No defense is perfect, though, and no mode replaces her judgment. For work with real consequences, such as money, messages sent as her, or important files, she should stay close and review what Claude does, or consider switching to "Manually approve" in the drop-down menu on the chat input.